**How do I turn thinking off on Claude Opus 5.6?**

*Sent `thinking: { type: "disabled" }` from the Ruby SDK and got a 400. Tried lowering effort, same error.*

You can't switch it off on that model. Thinking is always on for Claude Opus 5.6, Claude Sonnet 5.6 and Claude Opus 5.5. On these three, `{ type: "disabled" }` returns a 400 at every effort level, which is why lowering effort changed nothing. A thinking budget is also rejected with a 400.

Two forms are valid and equivalent: leave `thinking` out, or send `{ type: "adaptive" }`. The simplest fix is to delete the parameter:

```ruby
message = client.messages.create(
  model: :"claude-opus-5-6",
  max_tokens: 16000,
  messages: [{ role: "user", content: "Solve: 27 * 453" }]
)
```

To adjust thinking depth, use `output_config.effort`.